**I'm fairly new to Claude Code. It tried to fetch a slow page and gave up with "No data for 30s". Can I make it more patient?**

That message comes from the silence limit on WebFetch, the tool Claude Code uses to fetch pages. `CLAUDE_CODE_WEBFETCH_SILENCE_MS` is the maximum number of milliseconds WebFetch waits with no data arriving before it fails. The variable requires Claude Code v2.1.333 or later, and its default is `30000` (30 seconds) on v2.1.336 or later.

To wait up to 50 seconds:

```bash
export CLAUDE_CODE_WEBFETCH_SILENCE_MS=50000
claude
```

Setting it to `0` turns this limit off, but that doesn't promise an unlimited wait. With `0` or any value above `60000`, a fetch can still time out after 60 seconds with no data.